On a Dependabot pull request, the same GitHub Actions workflow can run with two different levels of access. Runs that Dependabot starts, and re-runs of them, get Dependabot secrets rather than Actions secrets for most events, along with a token that defaults to read-only. Runs started by a push or a label from Claude's PR Steward are treated like a teammate's, with the same Actions secrets and token permissions. Review your Actions secrets and `GITHUB_TOKEN` permissions before listing Dependabot for PR Steward.